CMEK (customer-managed encryption keys) on Claude Models on Google Cloud (Anthropic managed) works with Google Cloud KMS keys. Your Anthropic account representative turns it on for the organization first; then you create, add, verify, and attach the key. CMEK has a side effect on HIPAA readiness: when any workspace has such a key, Anthropic might not email the record that you accepted its Business Associate Agreement (BAA). After accepting, download the BAA from the **HIPAA compliance** card in the Claude Console.